Tickets at a company that sells 3D printers often land with the firmware team, only to be passed to shipping or billing by hand. The developer has brought in Claude to sort them and needs figures that show whether the first assignment sticks.

Two related measures apply, and both are useful whether or not a large language model does the routing. Routing accuracy is the percentage of all tickets assigned to the appropriate team or individual on the first try. Industry benchmarks often aim for 90–95 percent, though this can vary with the complexity of the support structure.

The rerouting rate shows how often tickets need to be reassigned after initial routing, and a lower rate suggests more accurate initial routing. The developer aims for below 10 percent. Top-performing systems reach 5 percent or less.